A beekeeping advice service wants to compare models by reassigning each keeper's season-long thread at random, sometimes to the newer model and sometimes back. The developer assumes that direction doesn't matter, but for reasoning it does.

Claude's earlier reasoning travels in `thinking` blocks. Claude Fable 5.2 reads blocks written by Claude Fable 5, so a thread that goes from `claude-fable-5` to `claude-fable-5-2` holds on to that reasoning. Claude Fable 5 can't read Claude Fable 5.2's blocks, so the opposite move loses whatever Claude Fable 5.2 had worked out. The API drops the unreadable blocks and the request still succeeds.

The same loss applies if a router or fallback sends the thread from Claude Fable 5.2 to Claude Opus 5.5: later turns run without those blocks. Assigning a model once per thread avoids the backward moves.